**Worked example: from a doubtful conversion count to a plan**

Suppose an advertiser is considering a larger TikTok budget but notices that conversion events from the browser and from the server do not agree. The TikTok Ads Optimizer - Automations.app plugin, listed in the Claude marketplace on claude.com, has read-only agent skills that cover each part of this situation. The sequence below is one reasonable way to use them, and the descriptions of each skill follow the plugin's listing.

**Step 1: check the measurement.** The advertiser turns to `tiktok-ads-conversion-qa`. This skill diagnoses browser/server conversion events, deduplication (counting one conversion once when it is reported twice), attribution (assigning credit for a conversion), and discrepancies between the Pixel and the Events API. The mismatch that prompted the inquiry falls within that list.

**Step 2: examine the spend.** With the conversion question diagnosed, the advertiser uses `tiktok-ads-auction-budget`. Before proposing budget changes, it reviews how TikTok spend is pacing, what the bids are, the learning status and the marginal cost. What comes out is a proposal that rests on that review.

**Step 3: write it up.** The last skill is `tiktok-ads-action-plan`. Its input is verified TikTok campaign findings, so the advertiser brings the results from the earlier steps that have been confirmed. From these the skill produces an evidence-backed optimization plan together with a review checklist.

In this example the three skills play separate roles: the first diagnoses events, the second reviews and proposes on budget, and the third converts verified findings into a plan.